The Calculation Integrity Rule is part of `earnings-preview-single`, the S&P Global plugin skill that writes single-company earnings previews. It covers multi-step calculations such as implied quarterly figures from annual guidance, LTM (Last Twelve Months) P/E, y/y growth rates and segment y/y changes. Each step has to be written out explicitly, and each intermediate result verified before the next step uses it. When in doubt, the rule says to recompute from raw data instead of reusing an earlier intermediate.